**Q: We use Claude Code through Vertex and mostly write in Japanese. Auto-compact always seemed to kick in too late. Was that ever fixed?**

Yes. Claude Code 2.1.353 (December 18, 2026) improved auto-compact, the automatic compaction of a conversation, on Bedrock, Vertex and Foundry, and also when telemetry is off. Two things changed in those setups:

- Auto-compact no longer starts too late with code or with non-English text, which covers your Japanese conversations.
- Claude reads messages that you send during auto-compact right after it.

Since you're on Vertex, both improvements apply to you. Run `claude --version` to see whether your installed version has reached 2.1.353.